**Q: Where do the protocol version, client name and capabilities actually go in an MCP 2026-07-28 tool call that might trigger elicitation?**

They go in `params._meta`. In a Model Context Protocol (MCP) 2026-07-28 elicitation exchange, where a travel server asks the user to confirm a booking, both the first `tools/call` request and its retry carry this block:

```json
"_meta": {
  "io.modelcontextprotocol/protocolVersion": "2026-07-28",
  "io.modelcontextprotocol/clientInfo": {
    "name": "example-client",
    "version": "1.0.0"
  },
  "io.modelcontextprotocol/clientCapabilities": {
    "elicitation": {}
  }
}
```

The empty `elicitation` object declares support for form mode only. The server identifies itself in the `_meta` of its results, both the one that asks for input and the final one:

```json
"_meta": {
  "io.modelcontextprotocol/serverInfo": {
    "name": "travel-server",
    "version": "1.0.0"
  }
}
```